A developer for a school's course catalog sees that listing 200 classes fires off a separate database request for each one, and the page crawls.

This is the N+1 query problem, caused by database calls made inside loops. Anthropic's article "Optimize code performance quickly" (October 6, 2025) uses it as an example for Claude Code, its agentic terminal coding tool. Claude Code scans the codebase for loops that trigger queries and identifies the ORM patterns responsible (an ORM, or object-relational mapper, turns code objects into database queries). It implements eager loading, which fetches related data up front, or batch queries. It then measures query reduction and response time improvements and generates tests against N+1 regressions. The article says Claude Code typically also identifies further optimizations, such as composite indexes on frequently queried columns or Redis caching for repeated queries.